**Writing documentation for the editor hover and for rustdoc**

When a developer hovers over an item in an editor, the opening line of its doc comment is shown first, so that line has to make sense by itself. To let rustdoc verify references between items, links take the form `` [`Type`] ``. Possible failures are named under `# Errors`. Anthropic applies these documentation rules to the public items of its `anthropic` crate, the Anthropic SDK for Rust.